The `beta:` namespace of the `ant` CLI holds the Claude API resources that are in beta, and its commands send the appropriate `anthropic-beta` header automatically. For agents, the `--debug` output of `ant beta:agents list` shows the value that `ant` adds:

```text
Anthropic-Beta: managed-agents-2026-04-01
```

The developer passes no flag to get this header. `--beta <header>` is only for overriding the default, for example to opt into a different schema version.